Quoting a job for a genealogy society, a freelancer needs to know how much backend work a family-history assistant involves. It should search the web, edit family-tree files, run scripts and keep notes between visits. Which parts must she host?

The tools that Anthropic provides on the Claude API are divided by where they execute. Client-side tools are run by the developer's harness, the application code around Claude. Server-side tools run on Anthropic infrastructure.

| Where it runs | Tools |
| --- | --- |
| Client | Bash, text editor, memory |
| Server | Code execution, web search / fetch |
| Client or server | Computer use |

Her estimate should include executing the file edits and implementing storage for memory. Web search needs no execution code from her, and scripts can go to code execution if she prefers not to manage a sandbox.